**Shortcut or literal characters? Keyboard input in browser use**

The string `"ctrl+a"` means two different things depending on which member of the Claude API's browser use tool (`browser_toolset_20260801`) receives it as `text`. Entered literally wherever focus currently sits, it is six characters, and that is the work of `type`. Pressed as a chord, it goes to `key`, which likewise understands a single key such as `"Enter"` and a space-separated sequence such as `"Backspace Backspace"`. Only `key` has `repeat`, an optional count between 1 and 100 whose default is 1; your application, which runs the browser, checks that bound.